**Post-incident review: truncated answers from a Claude Sonnet 5.6 support bot**

*Summary.* During a period of network instability, our Messages API streams to `claude-sonnet-5-6` dropped mid-response. Customers saw half-finished answers, and our ticket-tagging job retried in a way it should not have.

*Finding 1: nothing was saved.* The chat service forwarded text to the browser and kept no copy. Recovering an interrupted stream begins with saving all content received successfully before the error, so we had nothing to resume from. Our hand-written event loop also duplicated work that the Claude SDKs already do. Relying on the SDK's built-in message accumulation and error handling is the recommended practice, and we are switching to it.

*Finding 2: no continuation path.* For Claude 4.6 and later models, which include Claude Sonnet 5.6, the fix is a new request with a user message that contains the partial response and tells the model to carry on:

```text
Your previous response was interrupted and ended with [previous_response]. Continue from where you left off.
```

The rest of the answer then streams from where it stopped. This works for text only. A `tool_use` or `thinking` block that was cut off cannot be partially recovered.

*Finding 3: the tagging job tried to continue structured output.* That job uses structured outputs, and its retry code asked the model to finish the fragment. A stream with structured outputs or strict tools must not be continued from partial output. The correct handling is to discard the fragment and send the request again.

*Actions.* The chat service will capture content and send continuation requests. The tagging job will drop partial output and resend its request.